# Where the code-modernization progress pane gets its facts

The live progress pane of the code-modernization plugin for Claude Code is a display of what is on disk. It reads the files that the plugin's commands write under `analysis/<system>/` and `modernized/<system>/`, along with the legacy code itself. No model guesses any of it, and when a fact has not been written down, the pane shows it as missing.

The map of the code follows this rule, since the pane reads no programming language on its own. After `/code-modernization:modernize-map` has run, the map is taken from `topology.json`. Before that, it is read off the legacy tree: one tile per build module when build files exist (Maven, Gradle, npm, .NET projects, Go, Cargo, Python packages, Composer and more), one tile per source file when they do not, and one tile per directory when the tree is too big for a tile per file.

Test results also come from evidence left behind. The pane looks for a module's reports, which can be JUnit XML in the usual places, Visual Studio `.trx` files or `.modernize/test-report.json`. For a runner that writes no report, it uses a test command run in the module's directory during the session, such as Maven, Gradle, pytest, Jest, dotnet, go, cargo, rspec or phpunit.

Verification verdicts are computed by a script and merely displayed by the pane, which ignores any value that is not exactly `PROVEN`, `PARTLY PROVEN` or `NOT PROVEN`.

The pane itself is tested with `claude plugin test .`, the engine's own test kit, and has been run on Claude Code 2.1.280. Its README warns that the underlying hooks are written against a feature that may change from one release to another.